Priya asked for a four-slide company profile and is surprised to receive just the first slide and a request for her approval. That is how the fsi-strip-profile skill, in the investment-banking plugin of Anthropic's anthropics/financial-services repository, is meant to work. The skill builds strip profiles, the dense company profiles used in pitch books, and marks this rule as critical: create one slide at a time and get user approval before moving on. For each slide, Claude is told to create only that slide with PptxGenJS, the tool the skill uses to generate slides, and to show the slide image to the user with a download link. It must then stop and wait for explicit approval. Slide two is not created until Priya confirms slide one.